**Q: Which parts of the profile can `/ip-legal:customize` change?**

The customize skill of the ip-legal (IP Counsel) plugin, in Anthropic's claude-for-legal repository, has Claude display a map of the IP practice profile in eleven groups, each with a one-line summary of its current value:

1. Company / who you are
2. IP practice profile
3. Risk posture
4. People
5. Portfolio
6. Brand protection
7. Enforcement posture
8. Clearance and FTO (freedom to operate)
9. OSS review (open source software)
10. Workflow
11. Integrations

After showing this map, Claude asks what you want to adjust, and you either name one of the groups or describe the change yourself.